A copy editor has been handed a stock research report and asked whether any part runs too short. The report was assembled under Task 5 of the initiating-coverage skill, found in the equity-research plugin of Anthropic's anthropics/financial-services repository, and Task 5 gives a minimum and a target word count for ten sections. Eight of them are not flagged as critical. The Investment Summary on page 1 has a minimum of 500 and a target of 700. Investment Thesis, Company Description and Valuation Methodology each have 800 and 1,200. Risk Factors has 600 and 900, Management Bios has 1,000 and 1,400, Products & Services has 700 and 1,000, and Financial Analysis has 1,200 and 1,800. She compares each section's count with its minimum first. The whole report must total 10,000-15,000 words.